Q5, "Cadence", in the launch-your-agent skill's founder interview decides what starts an agent's runs on Claude Managed Agents. The answer "when I ask" maps to plain sessions, meaning a create call plus a kickoff. A recurring schedule, such as nightly or weekly, maps to a scheduled deployment with a cron `expression`, an IANA `timezone`, and `initial_events` carrying the kickoff. The guide advises testing a scheduled deployment instantly with the manual `run` endpoint before trusting the cron.